**Q: Something went wrong in Claude Duet. Where's the bug report form?**

You don't need one. In Claude Duet (research preview), the proactive agent you message in an ongoing thread, you can send feedback or report an issue directly from the chat. Tell Claude Duet in plain words what happened, and it passes your report to the Claude Duet team. A message might read: "I want to report an issue. You closed my invoice task before the reminder was drafted." General feedback travels the same way, so you can also use the chat to describe something you'd like the team to know about.